**Decision guide: Claude stops in the middle of Claude Science work**

Interruptions in Claude Science (beta) have different causes. Work out which one you're seeing before changing a setting.

**Is Claude asking you to approve step after step?** Open the permission setting in the message box and choose **Auto**. Claude then continues without stopping to ask about each step, and automated safety checks run before it takes most actions. The setting isn't available to everyone yet: if your message box offers **Chat** and **Cowork** as separate options, you don't have it.

**Is the prompt for a connector, with no Always allow option?** If you hold a custom role on an Enterprise plan, this fix belongs to an Owner of your organization. Ask them to set that connector to **Always allow** for your role under **Organization settings > Roles**, at claude.ai/admin-settings/roles.

**Did Claude switch models or pause, rather than ask permission?** That is what can happen when a message is flagged. The Claude Help Center has an article titled "Why Claude switched models in your conversation" in three versions, for Opus models, Sonnet models, and Fable models. They describe the kinds of requests that can be flagged and what happens next.

**Is your organization in the Life Sciences Verification Program (beta)?** When a message is flagged and your admin has assigned you more than one use case, confirm that the selected use case matches the work you're doing. The program's Help Center article, support.claude.com/en/articles/16975617, shows how to check the selection and how to switch it.